`oid`, `azp` and `tid` are Microsoft Entra token claims that an Anthropic federation rule can match for Claude API access. `oid`, the managed identity's object ID, is the default and authorizes one specific managed identity. `azp`, the calling identity's client ID, authorizes every workload that shares one app registration; for a managed identity it is unique to that identity and so equivalent to `oid`. `tid`, the tenant ID, adds defense in depth, as the issuer URL already pins the tenant.